**Q: Drafting an architecture note for my team. What is the exact sequence of steps in one pass of the Claude SDK tool runner, and which steps are ours to write?**

The tool runner is a beta helper in the Claude SDKs that automates the tool-calling loop. It is an iterable whose items are Claude's messages, and every pass goes the same way:

1. The runner inspects Claude's message for a tool use request.
2. When it finds one, it executes the requested tool.
3. It sends the tool's result to Claude automatically.
4. It yields Claude's next message to your loop.

The runner performs all four steps. Your team defines the tools, creates the runner and iterates over it. In Python the loop looks like this:

```python
for message in runner:
    print(message.content)
```